Jorge is bootstrapping a legal-news newsletter and watches every expense. While setting up an agent to summarize rulings, he wonders which model he will end up with and whether he has any say.

Anthropic's launch-your-agent skill, which builds agents on Claude Managed Agents, captures the model and budget posture during question 8 of its founder interview. The default is the newest Opus-class model. The skill's reasoning is quality first, since runs still cost cents.

Two departures exist, and each depends on what the founder says. The skill drops to a Sonnet-class model only if the founder explicitly wants cheaper or faster runs. It uses `speed: fast` only if the founder asks about latency. If Jorge raises neither point, his agent launches on the newest Opus-class model. If he states that he wants cheaper runs, it moves to Sonnet-class.